**Checklist for maintaining Claude Managed Agents agents over time**

An agent in Claude Managed Agents is a reusable, versioned configuration. A team that maintains one can run through these checks.

**When definitions live in a repository**

- Confirm that the `ant` CLI is version 1.30.0 or later, because `ant apply` needs it.
- Run `ant apply` to create and update agents, environments, skills, memory stores and deployments from the repository's files.
- Commit `claude-lock.json`, the lockfile in which the command records the resource IDs.

**Before sending an agent update**

- Leave out any field that should stay as it is, since omitted fields are preserved.
- Expect scalar fields to be replaced by the new value. Only `system` and `description` can be cleared with `null`, because `model` and `name` are mandatory.
- Send the complete list for `tools`, `mcp_servers` or `skills`. These arrays are fully replaced, so a list with one entry leaves the agent with that one entry. Both `null` and `[]` clear an array.
- Treat `metadata` differently from the arrays. It merges per key, and a key set to `null` is deleted.

This update clears the description and the MCP servers, removes one metadata key, sets another, and preserves everything else:

```json
{"description": null, "mcp_servers": [], "metadata": {"owner": null, "stage": "v1"}}
```

**When reviewing or retiring an agent**

- Remember the three lifecycle operations: update, which yields a new version; list versions, which returns the full history; and archive.
- Archive an agent only when no new sessions need it. Archiving makes it read-only, and new sessions cannot reference it, although sessions that already exist keep running.